The working location in Claude Cowork is the folder or Project chosen through Work in a folder in the chat bar. Once it is set, Cowork finds what is relevant to the task on its own. It then writes the result to that location as a real file, which the user can open, share, or keep editing.